Copying `curl` snippets into a notes file is how one developer of a crossword-clue generator has been talking to the Claude API, and every new endpoint means another snippet to look up. The `ant` CLI, Claude Platform's command-line tool, gives all endpoints one predictable shape: a resource, then an action, then flags. When a resource sits inside another one, a colon joins the names.

```text
ant <resource>[:<subresource>] <action> [flags]
```

With that shape in mind, the developer can read or write most commands. Here `models` and `messages` are resources, and `list` and `create` are actions:

```bash
ant models list
ant messages create --model claude-opus-5-6 --max-tokens 1024 ...
```

Two help commands replace the notes file. `ant --help` prints the full list of resources, and adding `--help` to a subcommand, as in `ant messages create --help`, shows the flags that it accepts.